**Q: How fast did goose catch on inside Block?**

Block reported two growth figures for codename goose, its open source AI agent that uses Claude on Databricks as the default model internally. Adoption doubled in just one month. User engagement, a separate measure, was rising 40-50% weekly, which Block tied to employees discovering new use cases for the agent. Both numbers come from Anthropic's case study on Block and describe growth as Block saw it at that time.